Moving a construction-bid estimator from the Claude API to Claude Platform on AWS, a developer checks which of the app's models can still be told how many tokens a long estimate may use. This is the task budget feature, in beta on the Messages API, configured with `output_config.task_budget` and the `task-budgets-2026-03-13` header. Claude Platform on AWS lists 11 models for it: Claude Fable 5.2, 5.1 and 5; Claude Opus 5.6, 5.5, 5, 4.8 and 4.7; Claude Sonnet 5.6 and 5.5; and Claude Haiku 5.5. Compared with the Claude API list, only the Mythos models are gone, including Claude Mythos Preview. The estimator's Opus and Sonnet routes carry over unchanged, while its Claude Mythos 5 route needs one of the 11 listed models to keep a budget on AWS.